**Troubleshooting: 400 responses from Get Connector Usage**

These entries cover the Claude API endpoint `GET /v1/organizations/analytics/connectors`, which serves organizations on a Claude Enterprise plan and needs an API key with the `read:analytics` scope.

**An unsupported dimension in `filter[]`.** Filters are written as `dimension:value`. The endpoint accepts four dimensions: `connector_name`, `product`, `rbac_group_id` and `user_id`. Anything else returns 400. A `user_id` value is the tagged `user_...` id that responses emit, and the list holds at most 100 entries.

**An unsupported dimension in `group_by[]`.** Grouping, which breaks usage out into separate rows, supports `product`, `rbac_group_id` and `user_id`, with at most 100 entries. `connector_name` is a filter dimension but not a grouping one, so `group_by[]=connector_name` returns 400.

**An unsupported sort field.** `order_by` takes `connector_name`, `distinct_user_count`, `read_call_count`, `unclassified_call_count` or `write_call_count`. Other values return 400.

**Call-count sorting over early dates.** The three call-count fields are rejected as sort fields when any requested day falls before 2026-05-29. This request fails for that reason:

```
GET /v1/organizations/analytics/connectors?date=2026-05-01&order_by=read_call_count
```

**Name sorting combined with grouping or certain filters.** `connector_name` is the default sort field, but sending it explicitly returns 400 when the request also has `group_by[]` or a filter on `product`, `rbac_group_id` or `user_id`. Sending `order` without `order_by` fails under the same conditions. Both of these are rejected:

```
GET /v1/organizations/analytics/connectors?group_by[]=user_id&order_by=connector_name
GET /v1/organizations/analytics/connectors?filter[]=product:chat&order=desc
```

Remove the sort parameters from such a request, or name a metric in `order_by`.